Building a project structure, managing users, searching and summarising documents and tracking project activity are data room tasks that one Claude marketplace listing says can be done in natural conversation with Claude, with no need to switch tools. The same listing promises "no compromises on security," a phrase that is the listing's own claim. The plugin it describes is Ideals, which lets users run their Ideals data room from Claude.